**Five wrong assumptions about `role: "system"` entries in `messages`**

The Claude Messages API lets supported models, such as Claude Opus 5.6, take system instructions partway through a conversation as entries in the `messages` array. These beliefs about the feature lead to bugs.

**"Appending a system message makes caching happen."** Caching starts only when the request has a `cache_control` field: the top-level one, `cache_control={"type": "ephemeral"}` in Python, for automatic caching, or an explicit breakpoint. Otherwise every request is charged the regular input token price for the full conversation, and there is no cached prefix to keep.

**"The first rule set stays in charge."** When two mid-conversation system messages conflict, the later one takes precedence over the earlier one.

**"A notice can go in as soon as Claude asks for a tool."** The gap between an `assistant` `tool_use` block and its answering `tool_result` is closed to system messages that carry content, and the request fails with a 400 error. The notice belongs after the `user` message that delivers the results, before Claude's next turn.

**"An effort change is always free of placement rules."** In beta, a system message with empty `content` that sets only `output_config.effort` can follow any turn, provided that it goes after everything already sent. The freedom ends when it is next to a system message with content. Consecutive `system` messages are judged together, and the stricter content rule then governs both.

**"An important document deserves the system role."** Retrieved documents, tool output and other third-party content stay in `tool_result` blocks regardless of importance. The sole relayed input that fits a system message is what the conversation's own end user typed, and Claude Sonnet 5.5 and Claude Haiku 5.5 do not use that relay pattern.